**Briefing: the retirement of Dispatch in Claude Cowork**

On December 11, 2026, Anthropic's Claude changelog published an entry titled "Dispatch in Claude Cowork is now retired." The entry carries the label "Deprecated," lists the product as Claude, and names Desktop as the affected surface. The retirement applies to everyone.

**What Dispatch involved.** Dispatch was a feature of Claude Cowork used with the Claude Desktop app on a person's computer. People sent it Dispatch messages, and scheduled tasks created in Dispatch ran on that computer.

**What has stopped.** Two things no longer work after the retirement:

- Users can no longer send Dispatch messages.
- Scheduled tasks that were created in Dispatch no longer run on the user's computer.

Someone who relied on a scheduled task set up in Dispatch should therefore not expect that task to fire on their machine anymore.

**What is available without it.** According to Anthropic, Claude Cowork can now run in the cloud. Because of this, a user can start tasks and check on them from web, desktop, or mobile, and Dispatch is not needed for either step. The announcement pairs the two statements directly: Dispatch is retired for everyone, and cloud-run Cowork lets people begin and monitor work from any of those three surfaces.